Ferry-delay announcements are drafted by the same service on two self-managed Kubernetes clusters: one whose issuer answers on the public internet, and one in a harbor office that outsiders cannot reach. The developer wonders whether both can be registered with Anthropic the same way.

In Workload Identity Federation (WIF) for the Claude API, Anthropic validates token signatures with the cluster's key set, the JWKS, and network reachability decides how the federation issuer supplies it.

The publicly reachable cluster uses discovery, which requires the JWKS endpoint to be reachable from the public internet over HTTPS on port 443:

```json
"jwks": {"type": "discovery"}
```

The harbor cluster uses `"type": "inline"` with its keys pasted in, and the developer must update them when the cluster rotates its signing key. Many self-managed clusters fall in this group, because an issuer URL such as `https://kubernetes.default.svc.cluster.local` is not publicly reachable.